Five hours is the reset interval that matters to people chatting with Claude without a paid subscription. How many messages they can send changes with demand, so no single count can be relied on. To keep access fair for everyone, Anthropic may apply further kinds of limits too. The five-hour cycle is the session-based usage limit of the free Claude plan.